**Q: A coworker told me Flexport has a plugin for Claude. Is that right, and where would I find it?**

Your coworker is right. Flexport is listed as a plugin in the Claude marketplace, at claude.com/marketplace/plugins/flexport. The listing page carries an "Add to Claude" option, which opens in a new tab, and it appears under the tagline "Make global trade so easy that there will be more of it." The same page describes the plugin as a way to work with logistics reference data, shipments, quotes, rates and freight bookings, and it lists 16 tools by name, including `track_shipment` and `rates_request_rate`.